**Q: A colleague told me the AWS Marketplace MCP for Claude only searches a small curated list of a few hundred products, and that it stops at search. Is that right?**

No, both parts differ from what its Claude marketplace listing says. The listing states that the AWS Marketplace MCP, offered as the AWS Marketplace plugin for Claude, helps you find a technology solution from over 30K software, data and services offerings on AWS Marketplace. It also describes two things beyond search: comparing alternatives and requesting private offers from sellers. So, by the listing's account, a user can look for a solution in that catalog, compare it with other options, and ask a seller for a private offer.